A research software engineer named Tomás is setting up Claude Code for a biotech team. He has heard about Anthropic's life sciences skills and wants the exact commands to get them onto his machine.

The work takes two steps. First he adds the Life Sciences Marketplace for Claude Code, which lives in the GitHub repository anthropics/life-sciences. Then he installs each skill (a domain-specific workflow that extends Claude's expertise) by its plugin ID, which has the form `<skill>@life-sciences`.

```bash
# Add the marketplace
/plugin marketplace add anthropics/life-sciences

# Install skills
/plugin install clinical-trial-protocol@life-sciences
/plugin install scientific-problem-selection@life-sciences
/plugin install binder-gauntlet@life-sciences
```

Each `/plugin install` line brings in one skill, so Tomás runs only the lines for the skills his team wants. The `@life-sciences` suffix is the same in all three IDs.